**Can I ask the Compliance API for 1,000 local sessions per request and then step backward through the pages?**

Neither is possible. On `GET /v1/compliance/apps/sessions/local`, the Claude Enterprise list of sessions on users' machines, `limit` defaults to 100 and has a maximum of 500 results per response. Pagination runs forward only.

Results arrive newest first by `created_at`, and ties follow a fixed server-side order. To continue, take the response's `next_page` value and send it as the `page` query parameter:

```text
GET /v1/compliance/apps/sessions/local?limit=500&page=page_AAEfQx7mPdLkq9Rt2VwHbZk
```

You have reached the end when `next_page` is `null`. That is the stop signal, since the response has no `has_more` field.